**Viewing and editing phone roles through the Zoom Phone API**

Listing a Zoom Phone account's roles and listing phone role targets fall under one granular OAuth scope, whereas getting a role's information and updating a role each have their own. The OAuth reference in the Zoom plugin (anthropics/knowledge-work-plugins) names them `phone:read:list_roles` for the two list calls, `phone:read:role` for role information and `phone:update:role` for updates. Every one ends in `:admin` or `:master`.

```
phone:read:list_roles:master
phone:read:role:master
phone:update:role:master
```